**Q: I run support for a small online shop and I'm new to the Claude API. Is there a worked example of a bot that handles order questions instead of just chatting?**

Yes. The Claude Cookbook recipe "Creating a customer service agent with client-side tools", published April 3, 2024, builds one with the `anthropic` Python SDK and sets the model to `claude-opus-5-5`. Client-side tools are functions that your own code runs when Claude asks for them. The recipe defines three:

- `get_customer_info` retrieves a customer's name, email and phone number by customer ID.
- `get_order_details` retrieves an order's ID, product name, quantity, price and status.
- `cancel_order` cancels an order by its ID.

With these, the chatbot looks up customers, retrieves orders and cancels them according to what the user requests. The data behind the tools is simulated.